**Planning a large one-time job on credits from a Claude subscription**

Suppose a developer wants to tag 40,000 archived product reviews with the Claude API, paying with the monthly credits that come with a Claude Max, Ultra, or Team plan. Three questions shape the plan.

*How can the job use fewer credits?* Tagging an archive doesn't need an immediate response, so it suits the Message Batches API, which costs 50 percent less. The tagging guidelines repeat from request to request, and repeated context is the case for prompt caching. The developer should also select a model that fits this particular task.

*Which limits apply?* Paying with included credits gives no exemption. Rate limits and spend limits work as they otherwise would, and every dollar of credit the job consumes counts toward the Claude Console organization's monthly spend cap. If other applications share the organization, they draw on the same balance, so the job's estimate has to fit under both the remaining credits and the remaining cap.

*What if the estimate is too low?* The subscription is safe from overage, because API usage is never billed to the Claude plan. Included credits are spent first and purchased credits second. With both at zero, the organization's API requests stop until the next monthly credits arrive, which would leave the archive partly tagged and halt the organization's other applications as well. The exception is an organization that Anthropic sales invoices: there, usage past the included credits is billed as usual, so an underestimate appears on the invoice.